While reviewing a teammate's pull request, a game studio's build engineer named Kwame wonders which individual tools of the agent can get their own settings. He wants a complete list to check the names against.

The change touches `anthropic_beta_bedrock_agent`, a Managed Agents agent on Amazon Bedrock in the Anthropic Terraform provider, which is in public beta. Per-tool overrides live in the list `tools.agent_toolset_20260401.configs`. Its entries can configure eight tools, each through an optional block that carries the tool's name: `bash`, `edit`, `glob`, `grep`, `read`, `web_fetch`, `web_search` and `write`. Kwame confirms that the two blocks in the pull request, `edit` and `grep`, are among those eight:

```terraform
tools = [{
  agent_toolset_20260401 = {
    configs = [
      { edit = { enabled = true } },
      { grep = { enabled = true } },
    ]
  }
}]
```